Marcus, a student writing a desktop alert tool, sees it crash on some messages because his code always tries to read the sender of an attached email. Other messages display fine.

His tool consumes messages shaped like those in the email-agent demo from the Claude Agent SDK demos repository (anthropics/claude-agent-sdk-demos). In that TypeScript demo, a listener is a script that reacts to email events, and a triggered listener produces this WebSocket message:

```typescript
{
  type: "listener_notification",
  listenerId: string,
  listenerName: string,
  priority: "low" | "normal" | "high",
  message: string,
  email?: {
    id: string,
    from: string,
    subject: string
  },
  timestamp: string
}
```

The `email` object is optional, which explains the crash. Marcus should check that it exists before reading `id`, `from` or `subject`. The fields `listenerId`, `listenerName`, `priority`, `message` and `timestamp` are not marked optional, and `priority` takes one of three values.